An agent chooses whether to load a skill having seen nothing but its description, which makes that short text the most important part. A good one runs to a sentence or two, uses a user's own wording to say what is covered and when loading makes sense, and does not resemble any other skill's description. The warning that similar-sounding skills get picked at random, along with these rules, comes from the fold step of Anthropic's single-agent-loop-kit.